Giving Claude a Gong credential in Claude Tag opens the door to Gong's HTTP API, but Claude also needs to know how to call that API. For that knowledge, pair the Gong connector with a plugin. Open the **Skills and plugins** tab (claude.ai/admin-settings/claude-tag?access=plugins) and add it there. The one to choose is the Gong plugin from Anthropic's plugin marketplace.